**Setup needed to try prompt versioning with Claude Managed Agents**

A machine with Python 3.11 or later, version 2.0.0 or later of the `anthropic` package, and an Anthropic API key in `ANTHROPIC_API_KEY` (set in the environment or a `.env` file) meets the software requirements. The notebook stops with an error when the key is missing, and it uses `claude-sonnet-5-5` unless `COOKBOOK_MODEL` names another model.

```python
import os
from dotenv import load_dotenv

load_dotenv()
if not os.getenv("ANTHROPIC_API_KEY"):
    raise RuntimeError("Set ANTHROPIC_API_KEY in your environment or .env file")
```

These requirements belong to the April 7, 2026 Claude Cookbook tutorial on Managed Agents prompt versioning and rollback.